`fast_mode_state` and `fast_mode_disabled_reason` are fields of `SDKControlInitializeResponse`, the `initializationResult()` return type in the TypeScript Agent SDK. On Claude Code v2.1.219 or later, `fast_mode_state` is always reported, as `"off"`, `"cooldown"` or `"on"`. When something blocks fast mode, `fast_mode_disabled_reason` comes with it and holds the reason code, so an app can explain the block without re-deriving availability. Before v2.1.219, the state was omitted when fast mode wasn't available, and no reason was ever sent.

```typescript
fast_mode_state?: "off" | "cooldown" | "on";
fast_mode_disabled_reason?: FastModeDisabledReason;
```